A systems programmer is reviewing a hook that bumps a counter inside a state file, and he is concerned that an interruption halfway through the write could leave the file damaged.

The ralph-loop plugin for Claude Code avoids editing the file in place. In `hooks/stop-hook.sh`, the new `iteration` value for `.claude/ralph-loop.local.md` is written to a temporary file first, and `mv` then moves that file over the state file, making the update atomic:

```bash
NEXT_ITERATION=$((ITERATION + 1))

TEMP_FILE="${RALPH_STATE_FILE}.tmp.$$"
sed "s/^iteration: .*/iteration: $NEXT_ITERATION/" "$RALPH_STATE_FILE" > "$TEMP_FILE"
mv "$TEMP_FILE" "$RALPH_STATE_FILE"
```

The `sed` expression replaces the line beginning with `iteration:` and passes the other lines through unchanged. The temp file is named `${RALPH_STATE_FILE}.tmp.$$`. According to the plugin-dev toolkit's plugin-settings skill, this temp-file-and-move approach prevents corruption if the process is interrupted.